The night before a product launch, a marketing coordinator has a deck that needs wording changes, tidier formatting, and a check that it matches the company's brand. The Auxi plugin for Claude covers each of these jobs through a skill it includes, named `auxi`. According to its description, the `auxi` skill is for operating PowerPoint through auxi, and it handles four kinds of work on slides and decks: editing, formatting, checking and brand-checking. The coordinator's wording changes fall under editing, the tidying falls under formatting, and the brand question falls under brand-checking. The skill ships in the plugin together with the auxi connector and teaches Claude which auxi tool answers which request. Most of those tools work only while the auxi add-in is running in PowerPoint.